**The Zoom plugin's webhooks preflight: scope and setup checks**

Anthropic's knowledge-work-plugins repository on GitHub has a partner-built folder, and in it is the Zoom plugin, a Claude plugin for planning, building and debugging Zoom integrations. One of its files, `skills/webhooks/RUNBOOK.md`, is titled "Webhooks 5-Minute Preflight Runbook". It is meant to be used before deep debugging, because it catches common webhook failures quickly. The runbook calls itself a recommended operational convention rather than a required skill file; the standard entrypoint for an agent skill is `SKILL.md`.

Five confirmations come first, in a fixed order: endpoint reachability, signature verification, URL validation handling, event subscription setup and processing pattern. Quick probes, a fast decision tree, and a retry and idempotency guardrail follow them.

Three of those confirmations concern how the receiver is set up. Reachability means that the receiver exposes a public HTTPS endpoint that Zoom can reach, and that a reverse proxy in front of it routes to the correct service path.

URL validation is a challenge that arrives with `event = endpoint.url_validation`. The receiver hashes `payload.plainToken` with its webhook secret and, when required, returns the expected `plainToken` together with the computed `encryptedToken`. Both values must be returned exactly.

Subscription setup is checked in the Zoom app config. Feature/Event subscriptions must be enabled there, and the event types that the integration requires must be both selected and saved.